An admin who has already saved a credential for a service in Claude Tag, either in a different bundle or on the **Claude's connectors** tab, won't be able to select it while filling a bundle. Every connector (Claude's own credential for a tool it uses from Slack) added to a bundle is set up with a fresh credential that the bundle owns. This holds for connectors added through the bundle page's **What's in it** list.